For programmes there are four tools: `get-programmes`, `get-programmes-assets`, `get-programmes-questions` and `get-programmes-units`. For key stages, the phases of England's national curriculum, there are five: `get-key-stages`, `get-key-stages-subject-assets`, `get-key-stages-subject-lessons`, `get-key-stages-subject-questions` and `get-key-stages-subject-units`. All nine appear in the tool list of the Oak National Academy connector, which lets Claude draw on Oak's teaching resources across 17 subjects and Key Stages 1 to 4.